**Why the MCP Inspector's server list may be read-only**

A server list that can't be edited in the MCP Inspector web client traces back to how the Inspector was launched. If the list is a single ad-hoc server kept in memory, the launch used `--server-url <url>` or a positional command such as `node build/index.js`. If the list comes from a file that the Inspector leaves untouched, neither writing nor seeding it, the launch used `--config <path>`. For an editable file-backed list, the flag is `--catalog <path>`.